A team that wants to run Claude Managed Agents self-hosted sandboxes on Kubernetes gained dedicated building blocks for that setup on 2026-11-06. On that date a dispatcher, a sandbox image and a Helm chart were added for the purpose. These pieces belong to the sandboxes component of the anthropics/anthropic-cli repository, and the release that introduced them was numbered 0.1.0.